To assume the transcripts or review IAM role on a customer's Enterprise Frontier Safeguards (EFS) S3 bucket for Claude Platform, a caller has to pass several checks together. It must be an Anthropic role in AWS account 804820989669, belong to Anthropic's AWS organization (`aws:PrincipalOrgID`), present the expected `sts:ExternalId`, and set a `sts:SourceIdentity` from the role's allowed list. A role that sits under a path, matching `role/*/*`, does not qualify. The name pattern then depends on the target: review access goes to `anthropic-review-broker-*` roles, and transcripts access to `anthropic-storage-broker-*` roles.